A journalist in Chennai is writing a story on the Indian economy and wants the government's own numbers. She would rather ask for them in ordinary sentences, and she already works in Claude.

The Claude marketplace has a listing that fits her need. It is called MoSPI, and its tagline reads "India's official statistics via natural language." The listing offers access to India's official government statistics through natural language, which means everyday wording of the kind she would use with a colleague. The name is the abbreviation of the Ministry of Statistics and Programme Implementation, the Government of India ministry that the data comes from.

To get it, she opens the MoSPI page at https://claude.com/marketplace/plugins/mospi and selects "Add to Claude," which opens in a new tab.